**Q: Which script tags load the Zoom Meeting SDK for Web from a CDN?**

For Client View, the full-page Zoom meeting experience, the Meeting SDK web reference in the partner-built Zoom plugin for Claude loads six scripts from `https://source.zoom.us/3.1.6/`. Five vendor libraries under `lib/vendor/` come first: React, React DOM, Redux, Redux Thunk and Lodash. The meeting script `zoom-meeting-3.1.6.min.js` follows them.

```html
<script src="https://source.zoom.us/3.1.6/lib/vendor/react.min.js"></script>
<script src="https://source.zoom.us/3.1.6/lib/vendor/react-dom.min.js"></script>
<script src="https://source.zoom.us/3.1.6/lib/vendor/redux.min.js"></script>
<script src="https://source.zoom.us/3.1.6/lib/vendor/redux-thunk.min.js"></script>
<script src="https://source.zoom.us/3.1.6/lib/vendor/lodash.min.js"></script>
<script src="https://source.zoom.us/3.1.6/zoom-meeting-3.1.6.min.js"></script>
```

These scripts provide `ZoomMtg`, the Client View object. Component View's `ZoomMtgEmbedded` comes from npm instead.